Only a genuinely ambiguous request earns a clarifying question about mode, and then just a single one: does the user want a summary of all changes across the contract, or a trace of a specific provision such as indemnity, liability or termination? Otherwise Claude is instructed to parse the wording and pick the mode without asking. That instruction comes from the amendment-history skill, found in the commercial-legal plugin of Anthropic's claude-for-legal GitHub repository.